A cost accountant has a file listing each job and the labor hours charged to it, with no breakdown by process step. She hopes it can serve as the record of real machine time for quoting.

Under the data-consolidate skill in Anthropic's Claude for Manufacturing plugin, it can't. An operation actuals file must carry a production work order, an operation sequence, a work center, hours booked (setup and run, or one lumped figure) and a quantity completed. It usually also carries part number, closed date and unit of measure.

Her file has a work order and hours but no operation sequence, which makes it a work order cost file. The skill says to name it as such and not to load it into `operation_actuals`. She needs an export that includes the operation sequence along with the other required columns.